`.Value` on a response `ContentBlock` in the Anthropic C# SDK unwraps the block. `ContentBlock` is a union wrapper, meaning that each instance holds one of several variant objects, and `.Value` returns the variant inside. LINQ's `OfType<T>` can then keep only the desired type. With `TextBlock` the loop reads Claude's text through `text.Text`; replacing it with `.OfType<ThinkingBlock>()` collects the thinking blocks.

```csharp
// response is the result of await client.Messages.Create(parameters)
foreach (var text in response.Content.Select(b => b.Value).OfType<TextBlock>())
{
    Console.WriteLine(text.Text);
}
```